**Reporting a crash that left no message**

A real-estate app stitches room photos into virtual tours through a slow custom tool. When the stitching worker crashes, it sometimes returns an empty string or just a broken image, and the developer planned to forward that output to Claude unchanged.

With async tools on the Claude API, a call that ends in an error is reported with `status: "failed"` on its `tool_result` block. The `content` of such a block must be text, and it can't be empty. Results marked `is_error: true` follow the identical rule. Neither an empty string nor an image qualifies, so the application should supply a sentence of its own:

```json
{
  "type": "tool_result",
  "tool_use_id": "toolu_01",
  "content": "The stitching worker crashed before producing a tour.",
  "status": "failed"
}
```